Omar's Model Context Protocol (MCP) client already suggests values for prompt arguments. Now his users, who browse files through a server's `file:///{path}` template, want the same help when they type a path. He is unsure how to point a request at a template instead of a prompt.

The `ref` parameter of a `completion/complete` request, which names what is being completed, comes in two types. The type `ref/prompt`, a `PromptReference`, refers to a prompt by name:

```json
{"type": "ref/prompt", "name": "code_review"}
```

The type `ref/resource`, a `ResourceTemplateReference`, refers to a resource through its `uri`, which can be a URI or a URI template:

```json
{"type": "ref/resource", "uri": "file:///{path}"}
```

For path suggestions, Omar sends the second form as the `ref`.